September 18 was set as the opening date for four fall webinar sessions that Anthropic scheduled on running Claude safely at enterprise scale. The announced format for every one of them is a live session with Q&A from the audience. Together the four sessions make up the fall schedule of Anthropic's series "Claude in Production: Executive Briefings."